Amara, a systems administrator at a retailer, uploaded `marketplace.json` to a storage bucket under `amazonaws.com` and set the entry to `"required"`. The bucket belongs to her company, yet the plugins still show up as optional.

Claude Desktop on 3P treats these file hosts and their subdomains as public: `githubusercontent.com`, `github.io`, `gitlab.io`, `bitbucket.io`, `codeberg.page`, `jsdelivr.net`, `unpkg.com`, `pages.dev`, `workers.dev`, `r2.dev`, `netlify.app`, `vercel.app`, `web.app`, `firebaseapp.com`, `cloudfront.net`, `digitaloceanspaces.com`, `amazonaws.com`, `amazonaws.com.cn`, `googleapis.com`, and `core.windows.net`.

A `url` plugin marketplace on a public host needs a pin to install automatically, and behaves as `"available"` without one. Amara pins hers by setting `manifestSha256` to the hex SHA-256 of `marketplace.json`:

```json
{
  "source": "url",
  "url": "https://acme-plugins.s3.amazonaws.com/marketplace.json",
  "manifestSha256": "9f86d081884c7d659a2feaa0c55ad015a3bf4f1b2b0b822cd15d6c15b0f00a08",
  "installationPreference": "required"
}
```

Each plugin's archive also needs a `sha256`, or Claude Desktop leaves that plugin out.